Cache diagnostics is a Claude Platform feature that explains prompt cache misses. Prompt caching works by reusing a cached prompt prefix from a recent request. Cache diagnostics compares a request with your previous one and reports where the prompt prefix changed, which points to the reason for the miss.